Riders ask a city transit bot about bringing bikes, pets and strollers aboard, and every reply quotes the rider guide. The developer wants to catch made-up quotes but has read that question-answering agents on Claude Managed Agents (beta) shouldn't get a second model pass, since each extra pass multiplies the cost of every answer.

A check that calls no model is acceptable. Confirming that each cited quote appears word for word in the guide takes plain Python:

```python
def missing_quotes(quotes, guide_text):
    return [q for q in quotes if q not in guide_text]
```

When the list is not empty, the application can send the answer back to the same session, naming the quotes that failed. It does this a few times at most, so the retry needs a small, fixed cap. Opening another session or calling another model to judge the reply would be the discouraged second pass.